Targeted selection, as the sox-testing skill in Anthropic's Finance & Accounting plugin defines it, is a supplement to random selection for risk-based SOX testing. It picks items that have specific risk characteristics, namely high dollar amounts, unusual items and period-end items. The skill also requires that the rationale for targeted selections be documented.